**Repairing order entry agents after a version mismatch**

A wholesale bakery uses two Claude agents to key orders into an old desktop program that has no API. One was written with the computer use tool type `computer_20250124`, the other with `computer_20251124`. Following a model change, both get a 400 `invalid_request_error` from the Claude API saying that the model `does not support tool types`.

Each agent must send a computer use version that its model accepts, and there are two routes.

The first is the computer use toolset. On a model that supports it, the developer replaces either older type, `computer_20251124` or `computer_20250124`, with `computer_toolset_20260801`. Renaming the type is only the first step, and the other changes of the migration from `computer_20251124` have to follow.

The second is an earlier tool version. This route works only if one is listed for that particular model and platform, so the developer checks both before relying on it.